**Worked example: an agency session with AdWhispr Ads & Marketing Agent**

Suppose a small agency handles ads for two clients, a bakery and a bike shop, and also advertises its own services. The walk-through below follows the descriptions in the Claude marketplace listing for the AdWhispr Ads & Marketing Agent plugin.

**Connecting accounts.** The plugin connects Meta (Facebook and Instagram), Google, TikTok, X, ChatGPT Ads and LinkedIn accounts that the user holds. The listing says it provides real spend, clicks and conversions, along with keyword-level diagnostics on Google Search.

**Going through the clients.** The account lead uses `agency-multi-account`, which runs several clients' ad accounts from a single chat. It displays all connected accounts and reviews the bakery's performance, then the bike shop's. Changes the lead approves go in account by account, so the two clients' accounts are not mixed up.

**Deciding where money goes.** The lead asks where to shift budget, wanting to scale what works and cut what does not. That request fits `budget-reallocation`, which moves ad budget away from losers and toward winners. It does so with evidence and with explicit approval.

**Checking the agency's own ads.** For the agency's own account, the lead turns to `ads-manager`. It reads which ads are spending and converting, finds the leak, and makes "the one change that matters," showing a preview before anything is applied.